**Top-level routines in Claude Tag: where the output goes**

A Claude Tag routine is standing work that Claude runs on a schedule in a Slack channel. When you set one up at the channel's top level rather than inside a thread, Claude usually announces each run with a short top-level message. The work itself then happens in the thread beneath that announcement.